Claude Console sign-in is the browser-based way to authenticate in Claude Desktop on 3P when the inference provider is Anthropic's Claude API (`inferenceProvider` set to `anthropic`). The app opens the browser, where the user signs in and selects a Claude Console (API) organization. Usage is billed to the organization that the user selected. The option appears as **Sign in with Claude Console** when no static key or credential helper is configured.